A wedding planner's seating-chart tool stops listening the first time its agent goes quiet, which sometimes leaves half the tables unassigned.

In Claude Managed Agents, a `session.status_idle` event carries a stop reason, and the PHP loop has to read it. When `$event->stopReason->type` is `requires_action`, the session is waiting on your code. The loop keeps streaming and answers each call at its own event, for example a tool event whose permission is `ask`. An idle event with any other stop reason ends the loop, and the stream is then closed.

```php
// $stream comes from $client->beta->sessions->events->streamStream(...)
foreach ($stream as $event) {
    // answer paused calls here, at their own events
    if ($event->type === 'session.status_idle' && $event->stopReason->type !== 'requires_action') {
        break;
    }
}
$stream->close();
```

The same condition applies on a first connection and when tailing after a reconnect.